A design note for a real-estate listing generator says that tools should run asynchronously in each session. The Go developer reaches for a simple true-or-false switch in the code that starts a run, and the types do not line up.

Claude Managed Agents exposes this as the `AsyncTools` field on session creation. In the Go SDK it takes the union `anthropic.BetaManagedAgentsSessionAsyncToolsParamsUnion`, a struct in which a field selects the variant. Setting `OfEnabled` to an empty params struct enables async tools for that session:

```go
session, err := client.Beta.Sessions.New(ctx, anthropic.BetaSessionNewParams{
    Agent:         anthropic.BetaSessionNewParamsAgentUnion{OfString: anthropic.String(agent.ID)},
    EnvironmentID: environment.ID,
    AsyncTools: anthropic.BetaManagedAgentsSessionAsyncToolsParamsUnion{
        OfEnabled: &anthropic.BetaManagedAgentsSessionAsyncToolsEnabledParams{},
    },
})
```

The braces after `BetaManagedAgentsSessionAsyncToolsEnabledParams` stay empty. Since the setting applies to the session being created, he includes it in each `client.Beta.Sessions.New` call that should have it.